A backend engineer named Tomasz is writing a form validator for an internal onboarding tool that brings people into his company's Anthropic organization. He needs to know which fields to force and which to let staff skip.

His tool calls the Claude API's Create Invite endpoint, `POST /v1/organizations/invites`, one of the beta organization endpoints. Two body parameters are required: `email`, a string in email format that identifies the person, and `role`, the organization role that the invited person receives. A third parameter, `rbac_group_ids`, is an optional array of role-based access control (RBAC) group IDs; a non-empty array works only for Claude Enterprise organizations with RBAC groups. The `anthropic-version` header is optional as well. The smallest body Tomasz can send looks like this:

```json
{
  "email": "user@example.com",
  "role": "developer"
}
```